A game studio has just opened a Claude API workspace for a new title. Its backend programmer wants that single workspace added to the ones named on the studio's existing tracing export, without resending every entry already there.

The export is a telemetry destination, an OpenTelemetry destination registered for the organization, and `include` and `exclude` destinations keep a workspace list. The beta Claude API endpoint Add a Telemetry Destination Workspace puts one workspace on that list:

```
POST /v1/organizations/telemetry_destinations/{destination_id}/workspaces/{workspace_id}
```

Both identifiers go in the path: `{destination_id}` for the destination and `{workspace_id}` for the new title's workspace. Each call adds one workspace, which suits his case better than the alternative of replacing the whole list with an update. A list holds at most 1,000 workspaces. He can confirm the result with `GET /v1/organizations/telemetry_destinations/{destination_id}/workspaces`.